Assembling a full message by hand from stream events is unnecessary when calling the Claude API from TypeScript. The Anthropic TypeScript SDK can accumulate the response itself while a `"text"` handler reacts to incoming text, and awaiting `stream.finalMessage()` then hands back the finished message. Both conveniences come from the streaming helper `client.messages.stream()`:

```typescript
const client = new Anthropic();

const stream = client.messages
  .stream({
    model: "claude-opus-5-6",
    max_tokens: 1024,
    messages: [{ role: "user", content: "Describe a lighthouse." }]
  })
  .on("text", (text) => console.log(text));

const message = await stream.finalMessage();
```